**Reconciling gross receipts to the payment processors**

Gross receipts on a business's return should reconcile to what its payment processors report, and the accountant needs to know which processor forms exist. One is the 1099-K that Square, like PayPal and Stripe, sends to the business when card receipts are above the threshold. It reports the business's income and says nothing about a contractor's. Passing a note about this form to the accountant is what Anthropic's Small Business plugin asks of Claude in its tax-season-organizer skill.